**Four Beliefs to Unlearn When Bringing Claude Into a Go Codebase**

**"An agent starts as code on the Messages API."** On Claude Platform, the default surface for building an agent is Claude Managed Agents, which is in beta. The default comes with a check attached: Managed Agents is missing from some platforms, so confirm that yours has it before committing.

**"Tool use means writing the loop myself."** Tool use is a back-and-forth in which Claude asks for a tool, your code runs it, and the result goes back. The Anthropic Go SDK has a tool runner, `BetaToolRunner`, that conducts this loop automatically, and it is recommended over a manual loop. It is a beta feature, provided via the `toolrunner` package. A manual loop still fits when a person must approve a call first, or for custom logging or conditional execution.

**"Every setup call in Go hands back an error."** The runner's constructor, found in the client's beta namespace, returns only the runner. A separate call such as `RunToCompletion` runs the loop:

```go
runner := client.Beta.Messages.NewToolRunner(
    []anthropic.BetaTool{weatherTool},
    anthropic.BetaToolRunnerParams{BetaMessageNewParams: params, MaxIterations: 5},
)
message, err := runner.RunToCompletion(ctx)
if err != nil {
    log.Fatal(err)
}
```

Here `weatherTool` is a tool built earlier and `params` is an `anthropic.BetaMessageNewParams` value.

**"A text block is a `TextBlock`."** The runner's result is a `*BetaMessage`, and its `Content` is a `[]BetaContentBlockUnion`. Each element is narrowed with `AsAny()`, and the case for text has to name the Beta type:

```go
for _, block := range message.Content {
    switch block := block.AsAny().(type) {
    case anthropic.BetaTextBlock:
        fmt.Println(block.Text)
    }
}
```

The non-beta `TextBlock` is the wrong name in this switch.